**Q: Our plugin points at an MCP server URL that we haven't listed in the Claude directory. What do users have to do before it works? Some of our customers are on Team plans.**

There's one extra step up front. When a Claude plugin references an MCP URL that isn't in the directory, the user first adds it as a custom connector from the plugin's page, and from then on the connector is labeled as custom. For your Team customers, and for anyone on an Enterprise plan, the job is split: an Owner adds the connector for the organization, and members then connect using their own accounts.